The operations developer at a school-bus routing firm wants a one-page triage card for nights when something secret slips out of the early-access link between Claude and the route servers.

That link is a research preview MCP tunnel in Claude Enterprise. When its page says "Use connect tokens for this tunnel" or shows a **Beta token**, there are three cases, and every one that applies is followed:

1. **Beta token:** it has no **Revoke**, so an Owner rotates it, disconnecting the tunnel clients that use it, and contacts the Anthropic account team.
2. **Tunnels API key, cluster, host or Owner's account:** an Owner first revokes each active key with **Manage keys** under **Tunnels API** on the **Tunnels** page, and follow-up steps depend on what was exposed.
3. **Anything else:** the compromise procedure if a compromise case applies, otherwise the leaked-token steps.

A tunnel marked "This is a beta tunnel" has separate steps.